Product teams keep bringing a technology lawyer new AI ideas and new AI suppliers, and she needs a consistent way to track, sort and assess them. The `ai-governance-legal` plugin in Anthropic's Claude for Legal has a command for each part of that work.

To keep a list of systems, `/ai-governance-legal:ai-inventory` maintains an EU AI Act per-system inventory that tracks each system's role and risk tier. When a proposal arrives, `/ai-governance-legal:use-case-triage` classifies the AI use case as approved, conditional, or no. For a closer look, `/ai-governance-legal:aia-generation` runs an AI impact assessment in house format. When a supplier sends its contract, `/ai-governance-legal:vendor-ai-review` reviews the vendor's AI terms against the team's governance positions. These outputs are drafts that aid her own analysis and do not state Anthropic's view of the law.